The `anthropic` package, Anthropic's Python SDK for the Claude API, first uses API version `2026-10-21` at version 2.0.0. SDK requests use the API version that was current when the SDK's major version was released, so a Python integration migrates from `2023-06-01` by upgrading to 2.0.0. Calls on Amazon Bedrock to a model numbered 4.6 or lower are the exception and should stay on their present SDK version.